**Exercise with answers: securing an agent that executes downloaded code**

A team uses Claude Managed Agents (beta) with a `self_hosted` environment, so tools execute in the team's container while Anthropic runs the agent loop. The agent builds and runs repositories the team did not write, for two unrelated projects. Decide who handles each concern and how.

**1. A build script tries to contact an arbitrary host. What stops it?**
Only the team's own network rules. The sandbox comes with no default limit on egress, so the team restricts it in its VPC or firewall.

**2. With that firewall in place, is `web_fetch` limited too?**
No. `web_fetch` and `web_search` run on Anthropic's servers. The team controls them through `enabled`, `allowed_domains` or `blocked_domains` in the agent toolset, and the organization's web settings on the Console's Capabilities page also govern them.

**3. A script attempts to act beyond its working directory. Does Anthropic intervene?**
Anthropic cannot sandbox tool execution inside the team's container. The team hardens the container and gives the tool process the fewest privileges it can work with. Checking the image and its supply chain is also the team's job, as Anthropic cannot verify either.

**4. Should both projects share one environment?**
Not if they are separate trust boundaries. For untrusted code, each boundary gets a workspace and an environment of its own, which here means two of each.

**5. Build output is written to the team's log store. Who decides when it is removed?**
The team does. Anthropic's ability to enforce retention ends once tool output is on the operator's infrastructure, leaving both log retention and redaction to the operator.